**`ToolParam.AllowedCallers` (Anthropic Go SDK)**

`AllowedCallers` is the field on `anthropic.ToolParam` that sets up programmatic tool calling for a custom tool on the Claude API. Its Go type is `[]string`, so the value is written as a slice of plain strings. It is a non-beta field. A tool that sets it is declared beside the code execution tool `CodeExecutionTool20260120Param`.

```go
AllowedCallers: []string{"code_execution_20260120"},
```